**Four mistaken beliefs about prefix mismatches on the Claude API**

On models with preserved thinking, such as Claude Fable 5.2 and Claude Haiku 5.5, a replayed `thinking` block is valid only if the `system` prompt, the `tools` and the messages before it match what produced it. The field `prefix_mismatch_behavior` controls what happens when they differ. Teams often misjudge it in these ways.

**"Omitting the field gives a safe default."** No single default exists. It differs by model and by surface, and an unset field can mean that the check is recorded without being applied. Set a value explicitly, under the header that enables the field.

**"`error` is the strict option, so production should always use it."** The value `"error"` fails the request loudly, which suits a harness where a mismatch can only be a bug. If you have measured a cause of mismatches and have not fixed it, `"error"` must stay out of production, because requests that carry that known edit would fail.

**"More mismatch entries mean a worse incident."** One early edit invalidates every thinking block after it, and the same stale block fails again on each later request that replays it. A long conversation with a single edit therefore inflates the count. Alert on the first `prefix_binding_mismatch` entry per conversation instead of on the number of entries.

**"An audit with no recommended changes wasted its budget."** A harness that never alters what it already sent has nothing to repair. When the captured conversations replayed thinking on most turns and nothing was dropped, "no changes recommended" is a successful result and the report should say so plainly. Both conditions are part of the result, so state the replay coverage beside the zero.